A security team may link its user profile to its approved Anthropic organization and still find no cyber access level applied to the requests that a Claude Platform partner sends for it. Two conditions beyond linking must be met. The team has to enable the level for that particular linked profile, and Anthropic has to permit the level on that platform. The place to enable it is the Cyber Verification Program's page in Anthropic's Verification Portal, and a team with several linked profiles repeats the step for each one.